MCP implementers, identity-provider vendors, and security practitioners who want to work together on how authorization functions in the Model Context Protocol have one chartered place to do so. That place is the MCP Authorization Interest Group (Auth IG). It is organized as an Interest Group, and no other venue holds a charter for MCP authorization work.